Some requests to the Claude API have a system prompt (text that guides Claude's responses) and others have none. For a request with none, Python code should leave the argument out of `client.messages.create` altogether, which is done by building the arguments in a dictionary and adding the prompt only when it exists:

```python
params = {
    "model": model,
    "max_tokens": 1000,
    "messages": messages,
}

if system:
    params["system"] = system

message = client.messages.create(**params)
```

The check is needed because the Claude API doesn't accept `system=None`.